**I declined the trust prompt in the Claude Code VS Code extension by accident. Do I have to reload the window? Also, Persian text in command output looks scrambled lately.**

No reload is needed. Claude Code 2.1.329 (November 19, 2026) added a line above the message box in the VS Code extension that appears after you decline the trust prompt. Choose Review trust on that line to bring the prompt back.

The scrambled text is a known effect of another change in that release. Command output in VS Code was changed to show hidden characters, and control sequences other than plain colors, as symbols. As a result, Persian, Khmer, Lao, Sinhala and Malayalam text can look broken or out of order.